# Comparing the Scenarios of the Zoom Plugin's Video SDK Flutter Guide

Anthropic's `knowledge-work-plugins` repository holds a partner-built Zoom plugin for Claude, which helps plan, build and debug Zoom integrations. The Flutter guide in its Video SDK skill describes app scenarios for the Zoom Video SDK, and the table sets them next to one another.

| Scenario | How the session or client is framed | What the app uses or controls |
|---|---|---|
| Custom mobile collaboration room | Teams join named sessions in a branded Flutter UI | Chat, the command channel and share helpers |
| Telehealth or support session app | The backend issues a session token per appointment | Audio and video, with strict permission and consent flows |
| Live class or cohort experience | An instructor hosts, with participant management | Optional transcription and cloud recording control |
| Event companion app | A lightweight mobile client for live events | Live stream/session status and quality telemetry |

Each row has its own organizing idea. Named sessions bring teams together in the collaboration room, and chat, the command channel and share helpers support their work. Appointments drive the telehealth or support app, whose backend supplies one session token for each of them while the app handles audio and video under strict permission and consent flows.

An instructor defines the class scenario by hosting and managing participants; transcription and control of cloud recording are extras that the guide marks as optional. The event companion differs in weight and purpose, since it is a light mobile client that reads live stream/session status and quality telemetry and adapts its user experience to them.